A game studio's tooling engineer loops over several workspaces, pointing each at the studio's Amazon S3 bucket. Two of them fail, one with `storage_profile_mismatch` and one with `transcripts_storage_required`.

Both are Admin API attach errors for customer-owned storage, the Enterprise Frontier Safeguards (EFS) feature that keeps a workspace's Sealed Safety Data in your own bucket. EFS is in beta.

`storage_profile_mismatch` states a matching rule: the bucket and the workspace must have the same user profile, or both must have none. The error's `message` says what to do, so the script should print it.

`transcripts_storage_required` means that setting `safeguards_storage` isn't enough for this request. Set `inference_data_privacy.transcripts_storage` too, in the same request, to type `external` with the same ID as `safeguards_storage`. That field sends Transcripts and Safety Cases to the bucket. Unless the `message` lists saved changes, neither failed request changed anything.